**So once a job closes, quote-build automatically compares my quoted hours with what the floor really ran?**

It does not. The quote-build skill in the Claude for Manufacturing plugin stores an operation record with each quote, covering details such as the part, the revision priced to, the operation sequence, and setup and run ranges. The skill's hours-ladder reference describes that record as "enough to compare against the actuals when the job closes, by part, revision and operation." It adds that the comparison itself is not built yet. The plugin's README also describes the project as a reference implementation that is not actively maintained or monitored.